Monday morning at a newsletter-drafting service: several publishers' token renewals are blocked, and nobody saw what happened over the weekend. The service uses Anthropic's Python refresh sample for Linked billing (Claude Platform OAuth, beta), so each stored record carries a `hold_reason` explaining the block. The value `"lost"` is written before every send. It's overwritten only when the first response's body contains `"error": "invalid_grant"`:

```python
if error_body(response).get("error") == "invalid_grant":
    save_tokens(connection_id, replace(held, hold_reason="invalid_grant"))
```

`held` is the on-hold copy of the tokens, and `error_body` parses the response. Later `refresh_connection()` calls raise `RefreshOnHoldError` with a message that starts with the connection ID and includes the stored reason, such as `Reason: invalid_grant.` For that reason, check before relinking: the publisher's organization may be suspended, in which case keep the refresh token, or a cause on the service's side may have hit every customer at once.